**The Cowork side panel in Chrome went live for all Pro subscribers on launch day, correct?**

That is mistaken. When Anthropic announced on August 12, 2026 that the Claude in Chrome side panel had become a Claude Cowork session, the plans that had it that day were Max and Team. For Pro users, Anthropic described a rollout "over the coming weeks," so a Pro subscriber who opened the extension's side panel on the announcement date might not have seen the new version yet. Enterprise plans follow a different rule: Claude in Chrome is off by default there, and an admin has to turn it on.